**Why an Opus 4.7 or Fable setup once carried `[1m]`**

A model ID ending in `[1m]` used to be the way to get a 1M token context window from Opus 4.7 and later, or from the Fable models, when running Claude Code on Google Cloud's Agent Platform (formerly Vertex AI). Without the suffix, those models ran at 200K. That behavior belonged to releases before v2.1.287; the 1M window is now their default on Agent Platform.